**Correcting a tool call before it runs**

Ingrid, a build engineer, kept seeing Claude Code commands that needed one small adjustment for her environment. She rejected each one and explained the fix, wishing a script could rewrite it for her.

A PreToolUse hook, custom logic that runs before a tool is used, fits this need. Claude Code 2.0.10 (October 8, 2025) allowed PreToolUse hooks to modify tool inputs, so Ingrid's hook could make the adjustment itself.

Three other 2.0.10 additions helped her daily work:

- MCP servers could be enabled or disabled by @mentioning them or in `/mcp`.
- Shell commands in bash mode gained tab completion.
- Pressing Ctrl-G opened the prompt for editing in the system's configured text editor, which suited the long instructions she had been drafting in a scratch file.